**A trailing slash or missing path can block all Claude Tag tokens**

Suppose a gateway's token verifier is given only the bare host, some other path, or an extra slash at the end as its expected issuer. It then turns away all tokens from Claude Tag's federated agent access, and the connection check's token fails along with the rest. The fix is to set the issuer, character for character and path included, to `https://identity.anthropic.com/agents`.